**Writing tools for Claude models that run the preserved-thinking check: size results on the way in**

Some Claude models on the Claude API run a preserved-thinking check that compares the conversation as the client sent it. The Preserved thinking documentation lists which ones. For a tool author, the consequence is about timing: a result should reach its final size before the first request that carries it.

Consider a browsing agent whose tools return page text and screenshots. A common older design sends everything in full, then collapses the results to one-line extracts when a work phase ends. That is client-side pruning, and it rewrites earlier turns. On these models it invalidates every thinking block that follows the edit, and the preserved-thinking migration guide lists the case as having no workaround.

The valid sequence is:

1. **Shrink before sending.** Cut tool results to what the task needs and downscale images first. A 1280×720 image is a safe default that caps near 1,200 tokens under the current formula, which should be verified in the Vision docs.
2. **Clear later on the server.** Context editing (clearing old tool uses or thinking) and compaction (summarize and continue) do not alter what the client sent, so the check does not count them as edits. The identical trim made in client code does count.
3. **If the client must shorten history, use one of two shapes.** Either compact into one summary message that replays nothing earlier, or prune and then drop every later thinking block. The second option loses that reasoning.

Server-side clearing is safe for thinking blocks but not free, since each context-editing pass rewrites the cached conversation.